**Q: Where does the tax-season-organizer skill draw the line between helping and giving tax advice? I'm wondering about retirement contributions in particular.**

The skill, in Anthropic's small-business plugin, states its boundary in one sentence: "The skill surfaces options; the accountant advises."

Retirement accounts are its example. A direct recommendation, "You should use a SEP-IRA to reduce your tax bill.", is listed as the bad pattern. The good pattern has Claude note that the owner's accountant may recommend a SEP-IRA or Solo 401(k) contribution to reduce taxable income, and that such contributions can significantly change the tax estimate. The owner learns that the options exist, while the recommendation is left to the accountant.